Delete Session (Amazon Bedrock) is a beta endpoint of the Claude API that permanently deletes a Managed Agents session. It uses the HTTP `DELETE` method, and the identifier of the session is placed in the URL path:

```
DELETE /anthropic/v1/sessions/{session_id}
```

The deletion is permanent. On Amazon Bedrock the path begins with `/anthropic/v1`, followed by `sessions` and the ID of the session to remove.